After a shop owner approves Claude billing, a craft-marketplace listing helper parks the returned code and walks the owner through a long setup wizard. Only at the end does it swap the code for tokens, and slow typists always fail.

Two values in the Claude Platform OAuth approval flow, a Beta Service that may change, are short-lived and single use. The authorization code lasts 5 minutes, and exchanging an expired or already used code returns `invalid_grant`. The app should exchange it on the callback and run the wizard afterward.

The earlier value is the `request_uri` from the pushed authorization request (PAR) endpoint, `https://auth.claude.com/v1/oauth/par`. It lasts 10 minutes. If it has expired or was already used, `auth.claude.com` shows an error page and doesn't redirect the browser. A "try again" button needs a new pushed authorization request each time.